**`context.tab_url` in a browser toolset `confirm` callback**

In the Anthropic Python SDK's `browser_toolset_20260801` (used through `client.beta.messages`), the `confirm` callback approves each call, and its `context.tab_url` holds the target tab's URL from the driver's last state report. The page may have moved since then, and an approved call runs wherever the tab is by that time. The value is `None` on the first call and for a tab the report does not list. That means an unknown page, not an empty tab. If approvals are remembered per site, ask again when the URL is missing or has no host, as with `about:blank` or a browser error page.

```py
page = json.dumps(context.tab_url) if context.tab_url else "an unknown page"
```